**A draft that jumps straight to the solution**

Ingrid, an SDK engineer, has drafted a Model Context Protocol (MCP) proposal with one line on why it matters, a loose sketch of the messages and nothing about the debate in her working group. She asks where to spend her remaining effort.

Three sections of a Specification Enhancement Proposal (SEP) have explicit standards:

- **Motivation.** An insufficient Motivation is by itself grounds for rejection, so her single line puts the whole SEP at risk.
- **Specification.** It must be detailed enough for independent, interoperable implementations, so Ingrid has to expand her sketch to that level.
- **Rationale.** It records the alternatives considered, the objections raised and the evidence of consensus.

Ingrid's working group debate belongs in the Rationale, including the designs that lost and the objections that members voiced.